Eleven tool names that begin with `checkout_session` appear in the tool list of a Claude plugin for custom apparel. Besides `checkout_session` itself, two names refer to an editor (`checkout_session_editor_init` and `checkout_session_editor_save`) and two end in status (`checkout_session_status` and `checkout_session_payment_status`). The remaining six are `checkout_session_add_product`, `checkout_session_blanks`, `checkout_session_checkout`, `checkout_session_colors_save`, `checkout_session_detail_previews` and `checkout_session_retry`. The plugin that lists this checkout family is Fourthwall.